A clinical researcher named Tobias has never used an AI tool for work. He assumes that any training on the subject is written for programmers, and he worries that he would be lost by the second lesson. His office mate, a bioinformatician, wonders whether the same training would suit her too.

Both belong to the intended audience of AI Fluency for Scientists (beta) on Claude Academy. The course is meant for working scientists in the life sciences, whether their work is at the bench, computational or clinical. No AI experience is needed, so Tobias can start without any preparation in AI. His clinical work and her computational work are both named in the audience, as is the work of the bench scientists down the hall.